"Async call" is the label that the stable async tools feature of the Claude Messages API gives to a tool call whose first result carries `status: "running"`. The first result is the `tool_result` block placed in the `user` message directly after the call. From that point the call is running, and it stays running until its final result, a `tool_result` block without that status, is in `messages`. Async tools work on select models, among them Claude Sonnet 5.6 and Claude Opus 4.8.